To let Claude reach a host that needs no credential, give a Claude Tag bundle an entry with `action.type` set to `allow`. Changing that one value to `block` blocks the host instead:

```json
{"match": {"hosts": ["status.example.com"]}, "action": {"type": "block"}}
```

Either body creates a domain entry when sent to `POST https://api.anthropic.com/v1/organizations/claude_tag/bundles/{bundle_id}/domains` in the Claude Tag API (beta, Claude Enterprise plan). An allow entry can narrow access to a host that the channel's environment already allows, while the fetch tool and plain HTTP requests fall outside a block entry.